When the supervisor in Claude Code stops, restarts, or updates the process of a background session, any background shell commands that the process started survive by default and pass to the session's next process. To have those commands stop at that point, set `CLAUDE_CODE_DISABLE_BG_EXIT_HANDOFF` to `1`, which needs Claude Code v2.1.196 or later. Even with this environment variable set, sending a session to the background with `/background` or `←` keeps its in-flight background work going.